**Usage-credits consent and the advisor**

On some plans, a Claude Code user has to agree to have a model's usage billed to usage credits before that model can act as the advisor, the second model Claude consults during a task. This consent comes in addition to the usual requirement that the main model supports the advisor tool, which is deprecated. The model family that carries this billing condition is Fable.